**Glossary: five Claude API features that control what an agent holds in context**

**Compaction.** A server-side step that summarizes the earlier part of a conversation and places the summary in a compaction block. It is meant for conversations likely to reach or pass the context window limit, and it acts within one session. An agent that uses it must handle `response.content` correctly, which is the critical implementation point.

**Context editing.** The removal of old tool results and thinking blocks once configurable thresholds are met. Nothing is summarized. It suits a transcript that has grown stale over many turns, and like compaction it is confined to a single session.

**Memory.** A pattern in which Claude reads and writes files in a memory directory. Among compaction, context editing and memory, it alone carries state from one session to the next, and its files outlast a process restart. The memory tool is client-side: Claude works with a `/memories` directory, and the developer implements the storage backend.

**Skill.** A folder of task-specific instructions built around a `SKILL.md` file. The skill's description sits in context by default. The full file stays out until a task calls for it, at which point Claude reads it.

**Tool search.** A feature for agents with a large tool set. Claude searches the set and loads the schemas relevant to the current request, so the rest do not have to occupy context upfront. Loaded definitions are appended to what is already present. Because nothing is swapped out, the existing prefix is preserved and the prompt cache stays valid.